**Is `{"cache_miss_reason": null}` the same as `diagnostics` being `null`? I've been treating both as "no differences found".**

They differ. In cache diagnostics on the Claude Messages API, a `diagnostics` object whose `cache_miss_reason` is `null` means the comparison with the previous request was still running when the response was serialized, which can occur when the response starts very quickly. It's inconclusive, so don't interpret it against `usage.cache_read_input_tokens`. Check the next turn instead.

In Python, handle it as its own case:

```python
if (
    response.diagnostics is not None
    and response.diagnostics.cache_miss_reason is None
):
    print("Comparison pending; check the next turn")
```

A fully `null` `diagnostics` field means the request omitted the object, it was a first turn with `previous_message_id: null`, or nothing diverged before the last breakpoint.